# One meeting, followed through its events

An application that embeds the Zoom Meeting SDK Web Client View, the full-page Zoom interface, learns what happens in a meeting through listeners. The Zoom plugin's `zoom-meeting-sdk-web-client-view` skill shows one pattern for all of them: pass an event name and a callback to `ZoomMtg.inMeetingServiceListener`.

```javascript
ZoomMtg.inMeetingServiceListener('onUserJoin', (data) => {
  console.log('User joined:', data);
});
```

**Connecting.** `onMeetingStatus` exposes the connection state as `data.status`. Connecting is 1, connected is 2, disconnected is 3 and reconnecting is 4.

**Arriving.** `onUserIsInWaitingRoom` concerns a user in the waiting room. `onUserJoin` reports a user joining, with data that includes `userId` and `userName`. `onUserUpdate` reports an update to a user.

**Communicating.** Chat messages arrive through `onReceiveChatMsg`. Transcription has its own event, `onReceiveTranscriptionMsg`, and translation uses `onReceiveTranslateMsg`.

**Leaving.** `onUserLeave` has nine reason codes, numbered 0 to 8, which can be grouped by name:

- Three describe a user's own exit: 2 is SELF_LEAVE_FROM_IN_MEETING, 3 is SELF_LEAVE_FROM_WAITING_ROOM and 4 is SELF_LEAVE_FROM_WAITING_FOR_HOST_START.
- Two describe removal: 6 is KICK_OUT_FROM_MEETING and 7 is KICK_OUT_FROM_WAITING_ROOM.
- One points to the host, since 1 is HOST_ENDED_MEETING.
- The rest are 5 for MEETING_TRANSFER, 8 for LEAVE_FROM_DISCLAIMER and 0 for OTHER.

The waiting room appears twice in that list. Code 3 marks a user who left it voluntarily, and code 7 marks one who was kicked out of it.